**Code review: enabling Anthropic-managed git on a containerized Claude Code runner**

The change under review turns on the Anthropic git proxy for a self-hosted runner (self-hosted environments are in public beta on Team and Enterprise plans). With the proxy, Anthropic serves git for the runner's sessions. The deployment began from the Docker Compose recipe, and the relevant settings are now:

```
environment:  CLAUDE_RUNNER_USE_GIT_PROXY=1
runner flags: --capacity 4 --push-outcome-on-release
```

**Comment 1, approved.** The environment variable is a valid switch, equivalent to passing `--use-anthropic-git-proxy` on the command. A container is also a suitable place for it, since the proxy must run in a container or under a dedicated user: the runner replaces that user's global git config.

**Comment 2, blocking.** `--capacity 4` is inherited from the recipe, and the Kubernetes recipe has the same value. Combined with the proxy, it makes the runner exit at startup on every orchestrator restart. Change it to `--capacity 1` and run more replicas.

**Comment 3, blocking.** The image keeps its git identity in `~/.gitconfig`, which the runner will delete. The same fate awaits the file named by `GIT_CONFIG_GLOBAL`, if set, and the whole `$XDG_CONFIG_HOME/git` directory (default `~/.config/git`). Move non-secret settings such as identity and `safe.directory` to the system configuration:

```dockerfile
RUN git config --system user.name "Claude" && \
    git config --system user.email "noreply@anthropic.com"
```

**Comment 4, blocking.** The change also removes the host's git credentials on the theory that Anthropic handles every push. The `--push-outcome-on-release` push, like any push from a `post-session` hook, still relies on the runner host's own git credentials and its network path to `github.com`. Restore them somewhere outside the global git config.